An architect is sketching a new service that every merge will depend on, and the simplest design is one process holding its history in memory. Sachin Malhotra advises against this in his September 14, 2026 lessons from scaling Anthropic's test impact analysis service, which selects the tests for each change. His first rule is "Keep state out of the process from the start." He would also avoid running any critical service as a single instance unless you can measure it and any canary changes. He says continuous integration (CI) is evolving too quickly to proceed any other way. Anthropic's original single process could not be horizontally sharded, and it later reached its memory limit by mid-afternoon on most weekdays. The team did not want to risk memory profiling it under heavy load. The redesign moved state to an in-memory data store.